At the start of term, Hana, who coordinates a university research lab, has two questions about the lab's organization on Anthropic's Claude API. She wants to see everyone the lab has asked to join, and she wants a closer look at the one request sent to a visiting student.

Two GET endpoints in the Invites resource answer these questions. List Invites lists the organization's invites, and Get Invite retrieves a single invite by its ID:

```
GET /v1/organizations/invites
GET /v1/organizations/invites/{invite_id}
```

For the overview, Hana calls the first path, which has no ID in it. For the visiting student, she calls the second and replaces `{invite_id}` with the ID of that invite. Both requests use the same method, so the ID at the end of the path is what separates Get Invite from List Invites.